**Where the advisor tool runs on Google Cloud**

The advisor tool on Claude Platform lets a faster, lower-cost executor model consult a higher-intelligence advisor model partway through a generation. The advisor reads the conversation and returns a plan or a course correction, and the executor carries on with the task.

On Claude Models on Google Cloud (Anthropic managed), the tool is in beta and is offered through the Messages API. That is the only API listed for the advisor tool on this platform. Claude Managed Agents, which supports an advisor on the Claude API and on Claude Platform on AWS, has no entry here. A developer on Google Cloud therefore configures the advisor as a tool of type `advisor_20260301` in the request's `tools` and includes the required beta header, `advisor-tool-2026-03-01`.

The supported models for this beta fall into three groups:

- **Fable and Mythos:** Claude Fable 5.2, Claude Mythos 5.2, Claude Fable 5.1, Claude Mythos 5.1, Claude Fable 5 and Claude Mythos 5.
- **Opus:** Claude Opus 5.6, Claude Opus 5.5, Claude Opus 5, Claude Opus 4.8, Claude Opus 4.7 and Claude Opus 4.6.
- **Sonnet and Haiku:** Claude Sonnet 5.6, Claude Sonnet 5.5, Claude Sonnet 5, Claude Sonnet 4.6, Claude Haiku 5.5 and Claude Haiku 4.5.

One model is absent from the Google Cloud list: Claude Mythos Preview. It is supported for the advisor tool on the Claude API, so it is the name to check when comparing the two platforms. The other eighteen models are listed on both.